**Q: I changed the schema of a tool mid-session on the Claude API. I assume I need a new name for it, and I'm nervous that a retry will define it twice. True?**

Neither worry applies under the `inline-tools-2026-09-15` beta. A `tool_addition` block by value, meaning one that carries the full tool definition inside an appended `role: "system"` message, handles both brand-new tools and existing names whose description or schema has changed.

What happens depends on the definition you send. If it differs from the current one, it replaces the tool from that message onward. If it is identical, nothing changes at all, which makes it safe to resend on a retry. Keep the name, append the updated definition, and leave the `tools` array untouched.